Elena's repository tool can't continue until it knows the user's GitHub username, and she wants a small form shown instead of failing the call.

An elicitation request, where the server asks the user for input, fits. The Model Context Protocol (MCP) proposal SEP-2322 (Multi Round-Trip Requests, created 2026-02-03) shows one as an entry in the server's `inputRequests` map:

```json5
"inputRequests": {
  "github_login": {
    "method": "elicitation/create",
    "params": {
      "mode": "form",
      "message": "Please provide your GitHub username",
      "requestedSchema": {
        "type": "object",
        "properties": { "name": { "type": "string" } },
        "required": ["name"]
      }
    }
  }
}
```

The client answers with an `ElicitResult` under the same server-assigned key:

```json5
"inputResponses": {
  "github_login": {
    "action": "accept",
    "content": { "name": "octocat" }
  }
}
```

SEP-2322 is Final and preserved as a historical record, so Elena should take the binding requirements from the current MCP specification.